**Signaling valid and invalid drops in Canopy**

A 300ms shake is the response when a dragged item is released somewhere invalid, whereas a successful drop ends with a 200ms spring that snaps the item into place. Earlier in the gesture, drop targets are marked by a highlighted border and tinted background, the moving item sits at 0.9 opacity, and the first 100ms of pick-up add a 1.02 scale, more shadow and slight rotation. This sequence is defined for the JIRA-like Canopy app in its build plan, `prompts/canopy/BUILD_PLAN.md`, found in Anthropic's archived `riv2025-long-horizon-coding-agent-demo` repository.